One user may connect Slack for messaging while another connects Microsoft Teams or some other chat tool with an MCP server. The files of the Enterprise Search plugin in anthropics/knowledge-work-plugins cover all of these cases with a single reference, `~~chat`. That reference follows a general pattern written as `~~category`: a placeholder that names a kind of tool and means whichever product the user connects for it, so `~~email` likewise stands for the user's connected email tool.